**Structured outputs in the Claude API: an overview**

Structured outputs hold Claude's responses to a JSON schema that the developer supplies. When a response finishes normally, it is valid against that schema and can be parsed. Structured outputs are not a separate tool that Claude calls. They enhance the Messages API in one or both of two places: the format of the response and the validation of tool parameters.

Two features make up structured outputs:

- **JSON outputs**, set through `output_config.format`, control the format of Claude's response.
- **Strict tool use**, turned on with `strict: true` on a tool, holds that tool's inputs to its schema.

The supported models are Claude Fable 5, Claude Fable 5.1 and Claude Fable 5.2; Claude Mythos 5, Claude Mythos 5.1 and Claude Mythos 5.2; Claude Opus 5.6, Claude Opus 5.5, Claude Opus 5 and Claude Opus 4.8; Claude Sonnet 5.6, Claude Sonnet 5.5 and Claude Sonnet 5; and Claude Haiku 5.5 and Claude Haiku 4.5. Four earlier models also support structured outputs: Claude Opus 4.7, Claude Opus 4.6, Claude Sonnet 4.6 and Claude Opus 4.5.

One exception depends on the organization. In a CMEK organization, neither strict tool use nor JSON outputs is available for Claude Fable or Claude Mythos models. Requests to those models in such an organization omit both `strict` and `output_config.format`, and the application's own code validates what comes back.